Tomasz, a backend engineer at a logistics firm, spends most of his day in Claude Code. He has been asked to look into the quality of the company's dispatch agent, and he would rather do that work from the tool he already has open.

The MLflow Skills plugin fits this setup. With it, a user can instrument, trace, evaluate and improve AI agents directly from Claude Code. The underlying platform is MLflow, which is open source and handles observability and evaluation.

There is one condition Tomasz has to meet before starting: the plugin requires MLflow 3.8+. If his project runs an earlier release, it falls short of that requirement. On 3.8 or later, he can begin with a request such as "set up MLflow for my project" or "instrument my agent with MLflow tracing".